The appointment-reminder bot at a veterinary clinic chain runs in a container image built on Python 3.9, and its developer wants to move it to the first major version of Anthropic's Python client library. She needs to know what else in the image has to change.

Two things changed at the foundation of the Claude Python SDK when v1.0 was released on August 20, 2026. First, v1.0 required Python 3.10 or later, so her 3.9 base image has to be upgraded before the SDK can be. Second, the HTTP layer, the library that the SDK uses to send requests to the Claude API, moved from `httpx` to `httpx2`. `httpx2` is a maintained fork of `httpx` and is API-compatible with it. The v1 migration guide in the `anthropic-sdk-python` repository lists every change with before-and-after snippets.